# Five mistaken beliefs about redefining tools in a Claude conversation

The Claude Messages API has a beta feature, enabled by the `inline-tools-2026-09-15` header, for defining a tool inside an appended `role: "system"` message. The definition travels in a `tool_addition` block, wrapped in a `tool` object of type `tool_definition`. These assumptions about it are wrong.

**"Sending a definition twice is dangerous."** An exact duplicate changes nothing, so retry logic can resend it freely.

**"A schema is fixed once the tool exists."** A definition with the same name and different content supersedes the old one, starting at the position where it appears. The same technique moves a server tool to a newer version.

**"Any reuse of a name is accepted."** Reuse works within one type of tool. Giving a tool a name that a different type already holds returns a 400 error whose `error.details.error_code` is `tool_name_conflict`. A version upgrade of the same tool isn't a change of type, so it passes.

**"The inline tools header covers whatever gets defined."** Dated tool types retain their own beta headers. When a server tool defined by value needs one, that header goes on every later request in the conversation, not only on the request that introduced the tool.

**"`cache_control` can be placed anywhere, at no cost."** A `definition` does accept the tool's normal configuration, `cache_control` and `defer_loading` included. Three restrictions apply, however. The setting goes in one spot, the block or the definition, and not in both. It is counted against the request's breakpoint limit. A definition that is deferred can't include it at all.